**Code review question: a teammate keeps one list for tool outputs and another for tool errors, and sends Claude two user messages. Is that the intended shape?**

The pattern for a hand-written Claude API loop uses a single list. Inside `while response.stop_reason == "tool_use"`, every `tool_use` block (a tool call from Claude) gets one result, and successes and failures both go into the same `tool_results` list. After that, the Python code appends Claude's own content as the assistant message, appends the complete list as one user message, and makes the next request:

```python
messages.append({"role": "assistant", "content": response.content})
messages.append({"role": "user", "content": tool_results})

response = client.messages.create(
    model="claude-opus-5-6",
    max_tokens=1024,
    tools=tools,
    messages=messages,
)
```

Failed entries are told apart by `"is_error": True`, not by a separate message.